Setting IAM policies aside, a pre-flight check for sending Claude requests through AWS comes down to four questions. Is the AWS account active and subscribed? Has the AWS CLI been installed and configured? Has the one-time step of enabling outbound web identity federation been done on this account? Do you have the workspace ID at hand? A yes to all four covers the prerequisites of Claude Platform on AWS that aren't IAM permissions, and the permissions are what remains to be granted.